**Why a new session stayed on Opus 5.5 instead of Opus 5.6**

A new terminal or VS Code session could remain on Opus 5.5 even though Claude Code 2.1.354 (December 21, 2026) made Opus 5.6 the default Opus on most plans and providers. This happened under two conditions together: Opus 5.6 can't run fast where the session runs, and the session has fast mode on. The way to switch is the model menu, by choosing Opus 5.6 there.